**Q: My cleanup script retries failed requests, and I assumed DELETE calls just succeed again when repeated. But the second time it detached the same Claude Tag Bundle Target, it got a 404. Is something broken?**

Nothing is broken. The beta Detach Bundle endpoint for Claude Tag in the Claude API (`DELETE /v1/organizations/claude_tag/bundles/{bundle_id}/targets/{target_id}`) returns 404 when a detach is repeated. The first successful request detaches the Bundle from the Slack channel or workspace and answers with HTTP 200 and `"type": "bundle_target_deleted"`. Sending the same request again for that `btgt_` identifier produces HTTP 404 rather than another confirmation. Write the retry logic so that it expects a 404 after a detach that already went through.